**Am I right that Armanino went with Amazon Bedrock for Claude because it was already an AWS shop?**

Yes, that matches Anthropic's case study on the accounting firm. Armanino had already built its modern serverless architecture on AWS, and the case study says this made Amazon Bedrock a natural fit for deploying AI applications. To support its AI goals, the firm chose Claude on Amazon Bedrock. The existing architecture explains the fit with Bedrock, while the choice of Claude came after Armanino looked at the models available there and ran a formal evaluation of them.